An Admin API member sign-out, sent as `POST /v1/organizations/users/{user_id}/sign_out` by a Claude Enterprise organization (beta), has effects with two different reaches:

| What is ended or removed | Reach |
| --- | --- |
| OAuth tokens | Only those issued for the organization that sends the request |
| Sessions, trusted devices, push-notification registrations | The person's whole account |

Since the items in the second row belong to the account, the person is also affected in their other organizations and on any individual plan.